**If the CA was revoked** is the procedure that the engineer follows when a check of a Claude Enterprise MCP tunnel finds no unknown certificate or token but shows that your certificate authority (CA) was revoked. Calls fail until the CA is replaced. Order matters when a connect token leaked: new connect tokens must be deployed first, and only then does the Owner ask the engineer to start the procedure.